**Wflow plugin for Claude: does the audit-trail skill work on documents in the "Sent to ERP" state?**

Yes, that is the state it targets. The `audit-trail` skill in the Wflow plugin generates an audit-trail PDF, meaning a document's event history, for wflow.com documents in the "Sent to ERP" state, whose identifier is `SentToERP`. After generating the PDF, the skill attaches it to each document as a regular attachment, so the history sits with the document that it describes. The skill works through the wflow MCP, the server connection that the Wflow plugin requires.